Allocating Claude Code spending to teams with the Claude Code Analytics API starts from per-model estimates in US cents. No other currency appears, because the currency code never varies from `USD`. A value of 113 therefore converts to $1.13, and a record that lists several Claude models carries a separate estimate for each one. In the JSON from this Admin API endpoint, the number is `amount` and the code is `currency`, both inside `estimated_cost` in each entry of the `model_breakdown` array.